Preventing incidents before a deploy, responding to them in real time and learning from post-mortems afterward are the three aims that one Claude marketplace listing names for a plugin that works from the IDE. Its scope runs across the whole incident lifecycle, from deploy safety through incident response and on-call management to retrospectives. That plugin is Rootly, powered by Rootly, and its page is claude.com/marketplace/plugins/rootly.